**Skills included in the Descope plugin**

The Descope plugin for Claude lists six skills under "What's included" in the Claude marketplace: `auth-review`, `auth0-to-descope`, `azure-ad-b2c-to-descope`, `descope-auth`, `descope-byos-builder` and `descope-fga-schema`. In that order, they handle static security review, migration from Auth0, migration from Azure AD B2C, integrating Descope authentication into applications, React "Bring Your Own Screen" (BYOS) custom UI, and Descope FGA (fine-grained authorization) schemas.